`dashboardWebinarParticipantsQOSSummary` identifies the Zoom QSS API operation summarized as "List webinar participants QoS Summary". According to the `qss.md` reference in the partner-built Zoom plugin for Claude, it belongs to the Dashboards tag, alongside the equivalent operation for meeting participants. It is a GET request whose path takes a `{webinarId}`:

```
GET /metrics/webinars/{webinarId}/participants/qos_summary
```